**I updated Claude Code and my own messages look formatted now, and the session names got shorter. Intentional?**

Yes, both arrived in Claude Code 2.1.234. Your prompts render markdown in the transcript the way replies do, with highlighted code blocks, inline code and lists. Auto-generated session titles became short, specific names such as "Login button bug", replacing sentences that restated the request, like "Fix the login button on mobile".

You may notice a third change from that release. In fullscreen mode, pressing Esc stopped clearing text you selected with the mouse. Esc interrupts or dismisses as usual, and the selection remains highlighted.